# Which call should a scheduled plugin check make?

A job that watches a plugin for new releases can use three Plugins API calls. All of them accept `read:plugins` on an Enterprise Admin API key, and the API is limited to Claude Enterprise organizations.

| Question | Call |
| --- | --- |
| What is the newest version right now? | `GET /v1/organizations/plugins/{plugin_id}/versions/latest` |
| Which versions am I missing? | `GET /v1/organizations/plugins/{plugin_id}/versions` |
| What files does this version contain? | `GET /v1/organizations/plugins/{plugin_id}/versions/{version}/content` |

The first call returns a single version. `latest` stands for the version that `latest_version_id` identifies when the request arrives, and a specific version ID can take its place. Use the list whenever the plugin's `served_version_id` or `latest_version_id` is new to the job, since the list reveals every version that has not been collected. Reserve the download for versions that are not on disk yet: their files are immutable, and every download counts toward the limit on read requests.

This Python SDK sketch covers the `latest_version_id` case, with `known` as the set of version IDs already saved:

```python
import anthropic

client = anthropic.Anthropic()
versions = client.organization.plugins.versions
plugin_id = "plugin_01Hq3vX8kZcN2mB7pR4tY9wL"

newest = versions.retrieve("latest", plugin_id=plugin_id)
print(newest.id, newest.manifest_version)

if newest.id not in known:
    for version in versions.list(plugin_id, limit=50):
        if version.id in known:
            continue
        with versions.with_streaming_response.download(
            version.id,
            plugin_id=plugin_id,
        ) as response:
            response.stream_to_file(f"{plugin_id}_{version.id}.zip")
```

Argument order differs between the methods. `retrieve` and `download` take the version positionally and `plugin_id` by keyword, while `list` takes the plugin ID positionally. The download needs a version ID and cannot use `latest`. Add an ID to `known` only after its archive opens, because an incomplete download can still return `200`.